**What do I need before the auxi plugin for Claude will work?**

The auxi plugin, which lets Claude work directly in a PowerPoint deck, has these requirements:

- an active auxi license
- Microsoft PowerPoint with the auxi add-in installed
- the add-in running and signed in
- a presentation open in PowerPoint

Having the add-in installed is therefore not enough; it also has to be running and signed in while a deck is open. One further condition applies to part of the feature set. Inserting team bios, deal tombstones and library slides requires that an admin has set up your organization's content library in auxi.